A technical writer, Hana, shares one style guide across several documentation folders by linking to it from each. In Claude Code she types `@style-guide.md`, an `@` mention that references a file in the prompt, and the result is `not read: symlink is broken or leaves the project`.

A symlink is a file entry that points to another file, and this message covers two cases with different fixes. If the symlink is broken, Hana repairs it. Otherwise, the link leads to a file outside the project, and she asks Claude to read the file that the symlink points to. She checks the link and finds it intact: the guide lives in a shared folder elsewhere on her disk. So she gives Claude that file's location and asks Claude to read it.